Jobs arrive at a print shop's order-intake system in mixed forms: some include scanned artwork, and some are very long text specifications. The developer routes them with an if/else chain of Claude model names, edited by hand from memory.

The Claude Models API lets the application select a model by capability at runtime. It answers three kinds of question: what the context window is for a given model, whether that model supports vision, thinking or effort, and which models support a given feature.

For artwork jobs, Python SDK code can ask which models accept images:

```python
vision_models = [m.id for m in client.models.list()
                 if m.capabilities and m.capabilities.image_input.supported]
```

The `m.capabilities` test comes first because that field can be `None`. For the long specifications, the code compares the job size with `max_input_tokens`, the context window that the API reports for each model.